To fill in every detail of a recurring Claude Cowork job yourself, use the **Create scheduled task** modal. It asks for a name, a prompt, an approval mode, and how often to run (hourly, daily, weekly, on weekdays, or manually), with the model and folder left optional. Choosing a folder limits runs to times when the computer is awake with Claude Desktop open. "Save" places the task on the **Scheduled tasks** page. You reach the modal through "Scheduled" in the left sidebar, "New task," and the option named "Set up manually."